A solo developer building a tutoring app wrote her own routine for shrinking long chat histories, and she asks whether her Claude client library has anything built in before she invests more time in it.

The Anthropic TypeScript SDK added the compaction parameter and signed compaction blocks in version 0.126.0 (2026-09-15). Both were released as beta, so she needs 0.126.0 or later and should treat them as beta features.

Two more API additions in that release may touch her code. It added `thinking_mismatch_allowed` entries to `input_transformations`, also in beta, so code that reads `input_transformations` has another kind of entry to account for. It also added enum types for the workspace data-residency geo fields, giving those fields a defined set of values in the TypeScript types. The enum types carried no beta label.